**A Claude Security scan from launch to exit code**

**At launch.** `claude-security --tui` starts a scan of the repository with the Claude Security plugin and takes over the terminal to show progress. From this point the top of the view reports the repository, branch, sandbox state and elapsed time.

**Through the stages.** The view names Setup, Inventory, Sweep, Research, Panel and Report, and highlights whichever is active. Counts of files and lines read, agents, tokens, leads and candidates are on screen alongside panels for agents, components, verifier votes, the scan target and the narration.

**When a researcher agent spots something.** The place in the code that it reports is called a lead.

**In the Panel stage.** The possible flaw is a candidate, and two or three verifier agents vote on it.

**At any moment while the scan runs.** Pressing `q` brings up a confirmation, where `y` stops the scan and `n` lets it continue. Two presses of `Ctrl+C` also stop it. A stopped scan cannot be continued, and it usually has no report.

**When the scan ends.** Findings, the flaws that the verifiers confirmed and the report lists, now show. They come first among the panels and are read in the same view.

**On closing the view.** After `q`, the command prints a summary and the paths of the report files, then exits with one of three codes:

- `0`: the scan is complete, or it had nothing to scan. Findings do not change this code.
- `1`: the scan is not complete.
- `2`: no scan started.